Two editors at a recipe site fixed the same wording in their meal-planning assistant's instructions within a minute of each other. The second save was rejected as a conflict, which puzzled the developer, because the text it sent was identical to what was already stored.

This is how Claude Managed Agents treats an agent update (`POST /v1/agents/{id}`) that includes `version`. An agent is a stored configuration with a version number. When the supplied `version` doesn't match the current one, the API returns a 409, even when the fields sent already equal the stored values. The second editor had loaded version 6, and the first editor's save had moved the agent to 7.

The fix is to re-read and retry. Call `GET /v1/agents/{id}`, take the fresh `.version`, and send the update again with that number.